A request to the Claude API that includes web search version `web_search_20260209` or later may come back with code execution output in it. The reason is that these versions, by default, name code execution in their `allowed_callers`. Whenever another tool in the request lists code execution there, the output of the executed code can arrive in a block of type `code_execution_tool_result`.